`datetime.now()`, `Date.now()` and `time.time()` break Claude API prompt caching when their output lands in the system prompt. The cache matches on the exact bytes of the prompt prefix, and a clock value changes that prefix on every request. `uuid4()`, `crypto.randomUUID()` and request IDs have the same effect when they appear early in the content, since each request becomes unique. This Python line shows the problem:

```python
system = f"Current time: {datetime.now()}\n{instructions}"
```

Everything after the timestamp is uncacheable.